**Two POST routes show up in the Claude Skills API, and I can't tell them apart. My invoice-parsing skill already exists and I just fixed a typo in its instructions. Which one do I use?**

Use the route that contains the skill's ID. An existing skill gets new content through Create Version:

```
POST /v1/skills/{id}/versions
```

Replace `{id}` with the ID of your invoice-parsing skill, which looks like `skill_abc123`. The shorter route, `POST /v1/skills`, is Create Skill. That call is for making a new skill, so it doesn't fit a fix to one you already have. On Claude Platform, a skill and its versions are separate resources, and each version is published underneath the skill that it belongs to.